**The `Projects` tool in the TypeScript Agent SDK**

`Projects` reads and writes the claude.ai Project attached to the session. Its input type is `ProjectsInput`, and it dispatches on the required `method` field. `project_info` returns project metadata and the doc list, `project_read` reads one doc by `path`, and `project_search` queries the project's knowledge base. The two methods that change the Project are `project_write`, which creates or replaces a doc, and `project_delete`, which deletes a doc by `path`.

```json
{ "method": "project_read", "path": "roadmap.md" }
```